**Q: If I tell my Claude Code project to do something on a schedule, what does it set up? And will creating a project break the scheduled tasks I already have?**

Asking for scheduled work inside a Claude Code project (Projects is in public beta) makes Claude create a cloud scheduled task. Its runs happen as threads, the sessions Claude starts within that project, and you can find the task in the project's **Scheduled tasks** view.

Your existing ones are safe: a scheduled task made outside any project continues to work independently. On Team and Enterprise plans, note one exception for tasks inside a project. While the organization's **Project coordinator** setting is turned off, those cloud scheduled tasks skip their runs.